**Two attempts at sorting, two 400 errors**

A product operations manager wants a top-ten list of the busiest Claude chat projects. Asking the server to sort by message count returns 400, and so does adding a descending sort to a per-member breakdown.

On the Claude API's Get Chat Project Usage endpoint (`GET /v1/organizations/analytics/apps/chat/projects`, Claude Enterprise plan, `read:analytics` key), the sort field `order_by` supports only `project_id`, which is also the default. Any other value returns 400. The direction parameter `order` takes `asc`, the default for that column, or `desc`. Sending `order_by`, or `order` without `order_by`, also returns 400 if the request has `group_by[]` or a filter on `rbac_group_id` or `user_id`.

An ungrouped query such as `?date=2026-03-05&order=desc` is valid. For the per-member breakdown she drops both sorting parameters, and for the top ten she ranks the returned rows by `message_count` in her own code.